Inspecting a schema or a model, running EXPLAIN, paging through results and executing a query remotely via Kamal are all tasks that one Claude marketplace plugin covers for apps on Ruby on Rails 8.2 or later. The queries themselves can be written either in SQL or in ActiveRecord, and access to the database stays read-only. That plugin is Rails Query, which relies on the `rails query` command.